At 6 a.m. daily, a marina-management company wants Claude to compile berth occupancy. Its developer sketches three requirements: the job's text on the company's own key, a trace of each run in the monitoring system, and access to a spreadsheet on the harbormaster's laptop.

Claude Enterprise with customer-managed encryption keys (CMEK) meets the first. A scheduled task in the unified Claude experience, which brings chat and Cowork together, has its name, its instructions and the content of its runs encrypted with the company's key.

The other two fail for runs in the cloud. OpenTelemetry export from cloud Cowork sessions is off, and cloud runs of scheduled tasks are included. Computer access, the setting that lets Claude use a member's computer in those runs, is also off and cannot be turned on. The design has to work without that export and without the laptop.